With `ANTHROPIC_IDENTITY_TOKEN_FILE` set, the Anthropic SDK loads the identity provider's JWT from that file anew for each Workload Identity Federation exchange, the step that yields a Claude API access token. Rotated projected tokens therefore take effect automatically. Kubernetes service-account tokens, for example, rotate well before their `exp` time. One condition applies: JWTs with a `jti` claim are single-use by default, so a new token has to be in the file at every refresh, or that refresh fails with `jti_reused`.